**So I added the `asana` server to Claude Code and nothing asked me to log in. Did I miss a step, and how can I tell whether it worked?**

The sign-in comes after the add command. The next time the `asana` MCP server is used, Claude Code opens your browser for Asana consent, and you approve the request there. After approving, confirm the connection by running this inside Claude Code:

```
/mcp
```

The list should show `asana` as **connected**. For a practical test of the Asana plugin, ask Claude Code to "list my Asana workspaces" or "show my assigned tasks."